# Troubleshooting: lists on the last import screen in Claude Desktop on 3P

When Claude Desktop on third-party (3P) finishes importing an export zip file, its last screen can show four lists. Each fix ends with importing the same file again.

**Folders with Code sessions not imported yet**
Copy the listed folders to the same paths on the new device, or to the same place under the new home folder if that path changed. Open each one in the **Code** tab, click **Trust workspace**, and repeat the import.

**Local MCP servers not imported yet**
Repeat the import. The MCP dialog shows at most five servers with their commands. Clicking **Add** makes the app try to start every listed server immediately, so click it only when you recognize each command. **Don't add** lets the rest of the import continue.

**Artifacts not imported yet**
These designs and slide decks were made in sessions that weren't imported. Run the import again, and include those sessions where it asks how far back to go.

**Artifacts already on this computer**
An import never updates a design or deck that the new device already has, so edits from the old device may be missing. To replace one, delete it under **Artifacts** on the new device and import again. Deleting also removes its comments and any edits made on the new device.

**Will repeating the import duplicate my data?**
With the same file it won't, apart from two cases: the first import couldn't copy a session's attached files or output files, or the automatic copy has since copied the imported data to a new configuration. A design or deck you deleted on the new device does come back. A new export behaves differently: a session that changed on the old device since the last export arrives as a separate session.